**Is the `AnthropicBackend` base URL change just a rename?**

*Terse question. Claude Java SDK, moving off v2. If I swap `getBaseUrl()` for `baseUrl()` on `AnthropicBackend`, do I have to recheck what comes back?*

No recheck is needed for that class. The Java SDK version that uses Claude API version `2026-10-21` removes `getBaseUrl()` from `AnthropicBackend`, and `baseUrl()` returns the same value that the removed method did. Update each call site and leave the surrounding logic alone.

```java
// Before
backend.getBaseUrl();

// After
backend.baseUrl();
```

`FoundryBackend` loses `getBaseUrl()` in the same release, and its `baseUrl()` has its own description: it returns the URL that requests go to, which ends in `/anthropic`. Review those call sites separately.